A developer building a market research service is writing a checklist for her first integration. Her agent should divide a pile of survey reports among many other agents and combine their findings, and she wants to know what her requests must include for that to work.

In Claude Managed Agents, the feature is called dynamic workflows. A workflow is a program the agent writes to run many agents, and a workflow run is one execution of it. Because the feature is in beta on every model, one beta header is required:

```
managed-agents-2026-04-01
```

Her checklist has two separate items. The beta header is required for using dynamic workflows and workflow runs, and the `workflows` setting in the agent's `multiagent` block turns the feature on or off. The feature is available on the Claude API, Claude Platform on AWS, and Claude Models on Google Cloud (Anthropic managed).